With a whiteboard listing eleven automation ideas, the founder of a B2B software startup has budget and attention for only one. He wants to know how companies that saw quick results made their choice.

According to Anthropic's article "Building AI agents for startups" (November 3, 2025), the pattern among startups getting early wins with AI agents is consistent: they pick one high-impact problem where automation would free up their most stretched resource. Anthropic gives three examples: candidate screening that consumes founder time, support requests that are piling up, and lead qualification that keeps sales teams from real prospects. Using that pattern, the founder first identifies which person or team is most stretched, then selects the single idea on the whiteboard that would relieve them.